`import-bundles/` is a folder in the application-data directory of Claude Desktop on third-party (3P). It contains the unzipped copy of a Claude Desktop export that a user chose to import. On macOS, the application-data directory that contains this folder is `~/Library/Application Support/Claude-3p/`, and on Linux it is `~/.config/Claude-3p/`.